A React component that joins a Zoom video session has to tell apart a join still under way, a failure and an active session. The boolean `isLoading` marks the first state, `isError` the second and `isInSession` the third, and any Error object is available as `error`. These four values are what the `useSession` hook of `@zoom/videosdk-react` hands back.

```tsx
const { isInSession, isLoading, isError, error } = useSession(topic, token, userName);

if (isError) {
  return <div className="error">Error: {error?.message}</div>;
}
```